"Tag key" and "value" name the two halves of a project tag, the beta Claude Enterprise label on a claude.ai project. The tag key is the reporting category, for example `cost_code`; claude.ai itself calls a tag key a "tag." The value is the actual code, for example `CC-4410`. Each tag key works in one of two ways: it accepts any valid value, or it accepts only values from a list that it keeps.